**The five subcommands of `/litigation-legal:matter-workspace` compared**

In Anthropic's litigation-legal plugin, one command manages matter workspaces, the per-matter folders that keep each client's or engagement's context separate. Its argument hint is:

```
<new | list | switch | close | none> [slug]
```

The skill tells Claude to dispatch on the first token of `$ARGUMENTS`, so the first word after the command selects the action. The slug, the matter's short name, follows for the three subcommands that act on a particular matter.

| Subcommand | Purpose | Files involved |
|---|---|---|
| `new <slug>` | Creates a workspace after a short intake interview | Writes `matters/<slug>/matter.md`, seeds `history.md` and `notes.md` |
| `list` | Prints a table of matters with their status and marks the active one | Enumerates `matters/*/matter.md` |
| `switch <slug>` | Sets the active matter | Updates the `Active matter:` line in the practice-level CLAUDE.md |
| `close <slug>` | Archives a matter | Moves its folder to `matters/_archived/<slug>/`, logs the close date in `history.md` |
| `none` | Detaches from any active matter | Sets `Active matter:` to `none — practice-level context only` |

The subcommands differ in what they touch. Both `switch` and `none` work on the `Active matter:` line of the practice profile, the first pointing it at a matter and the second leaving the user at practice level only. By contrast, `new` and `close` act on a matter's folder, creating it or moving it. None of the five deletes a matter: `close` never deletes, and a closed matter remains readable for retention and conflicts purposes.